Testers at a mobile banking-app agency rarely name their issue tracker when they chat with the team's assistant, which runs on `claude-opus-5-6`. The developer plans a rewriting step that would prepend "check Jira" to vague questions so that a lookup happens.

That step adds little. The Jira server is attached through the MCP connector, a beta Messages API feature for remote Model Context Protocol (MCP) servers. Once a server is connected, Claude, here `claude-opus-5-6`, calls one of its tools when the request maps to that tool's described capability.

The mapping can be explicit, as in "search Jira for open bugs". It can equally be implicit: with a Jira server attached, "what's blocking the release?" fits without the product being named. What counts is the match between the request and what the tool says it does, and the system prompt can steer how readily the call is made.